Kenji leads a design studio and needs to hire a producer. He opens Claude Cowork, types "write a job spec for a producer," and stops, suspecting he'll get something generic.

A recommended prompt exists for opening a role in Claude Cowork. With Cowork pointed at a folder holding his role spec template, leveling guide and team charter, Kenji pastes:

```
I'm opening a new role on my team. Walk me through the intake: what this person will own, the must-have versus nice-to-have skills, the level and reporting line, and what good looks like at 90 days. Push back where I'm vague. Then write the role spec in our standard format and list what's still open for the recruiter.
```

The prompt has Cowork interview him first, challenge loose answers, write to his template and separate unresolved questions for the recruiter. It works with or without the Human Resources plugin.